Flagged inputs and outputs are open only to the team managing the storage under Enterprise Frontier Safeguards (EFS), and nobody at Anthropic or the cloud provider sees inputs and outputs. Each risk that automated safety monitoring finds produces a record for review. A customer managing storage gets it from its cloud storage, while the company building on Claude uses an API where supported, or its cloud storage if it is the manager. Integration with security information and event management systems is also possible. The record is named a Safety Case.